**Q: I have `ANTHROPIC_BASE_URL` exported, yet `ant` disregards it whenever I pass a profile flag. Bug?**

That is the intended behavior in the latest version of the `ant` CLI. API requests that use a profile passed with `--profile` ignore three environment variables:

- `ANTHROPIC_API_KEY`
- `ANTHROPIC_AUTH_TOKEN`
- `ANTHROPIC_BASE_URL`

The flag is an exception to the Anthropic SDK's credential order. In that order, `ANTHROPIC_API_KEY` and `ANTHROPIC_AUTH_TOKEN` rank second and beat a profile selected through the `ANTHROPIC_PROFILE` variable, which ranks third. With `--profile`, an exported key or token no longer takes over. If the requests need a particular base URL, a profile's config file has a `base_url` field for it.